**Example documents and uncertainty flags**

An example document and an uncertainty request are two ways to improve a postmortem draft from Claude Cowork. Dropping an example you like into the working folder, the folder Claude is pointed at, leads Claude to match its structure and voice. Adding "flag anything you're not confident about" to the prompt marks the spots to check first during review.